`'display' => 'summarized'`, added next to `'type' => 'adaptive'` in the Anthropic PHP SDK's `thinking:` array, makes the Claude API return summarized thinking text. The setting is opt-in on Claude Fable 5/5.1/5.2, Mythos 5/5.1/5.2, Opus 4.7 and later, and Sonnet 5 and later. Their default display is omitted, so a request without the key gets empty thinking text.

```php
$message = $client->messages->create(
    model: 'claude-opus-5-6',
    maxTokens: 16000,
    thinking: ['type' => 'adaptive', 'display' => 'summarized'],
    messages: [
        ['role' => 'user', 'content' => 'How many seconds are in a week?'],
    ],
);
```